Callers to a veterinary clinic's appointment agent wait several seconds between turns, and the developer who built it on the Claude API has no repeatable way to tell whether a change helped. So far she has timed a few calls by hand and guessed.

The Claude Cookbook has a runnable notebook for this situation, titled "latency optimization on the Claude API," at https://platform.claude.com/cookbook/latency-optimization-latency-optimization. Latency means the time a model takes to process a prompt and generate an output. The notebook builds a latency eval, a test that measures that time, for a sample agent. She can run it to see how such an eval is constructed, then use it as a pattern for measuring her own agent. Anthropic advises getting a prompt to work well without model or prompt constraints first and trying latency reduction afterward, because optimizing too early can hide what top performance looks like.